Anthropic's guide "Building AI agents for the enterprise," announced on April 30, 2026, is organized around three pillars of enterprise AI transformation. It was put together to help leaders chart their path with AI. The guide illustrates the pillars with examples from organizations that were doing this work at the time, and it includes customer stories from L'Oreal, Lyft, and Rakuten.